`INSUFFICIENT_PRIVILEGES` is the error type that the Zoom plugin's troubleshooting guide checks for when a browser denies camera permission to a Zoom Video SDK web app. Denied camera or microphone permission makes `startVideo()` or `startAudio()` fail. The guide wraps the video call in try/catch and tells the user to allow camera access in browser settings.

```javascript
try {
  await stream.startVideo();
} catch (error) {
  if (error.type === 'INSUFFICIENT_PRIVILEGES') {
    // Permission denied - guide user
    alert('Please allow camera access in browser settings');
  }
}
```